A QA engineer for a chess-coaching app runs one test harness against development, staging and production, and each environment has its own area on Claude Platform. He currently swaps among three secrets because each works in only one place.

The areas are workspaces, and the behavior comes from key scope. A Developer API key is scoped either to one workspace or to the organization. A workspace-scoped key can access only the resources within its workspace, so the staging key can't reach production resources.

An organization-scoped Developer API key lets the harness hold a single secret. The harness then sends a workspace ID header on each Claude API request to choose the workspace for that call. Whether the engineer can create an organization-scoped key depends on his organization role. For a service that should touch only one environment, a workspace-scoped key remains the fit.